**Relayed text in a `user.message` event**

A `user.message` event in Claude Managed Agents (beta, header `managed-agents-2026-04-01`) can bring outside text to the agent, such as a message that your application relays. When you relay such text, say where it came from. Stating the origin lowers the risk but doesn't remove it. The `auto` permission policy can still treat the relayed text as your instruction.